**I'm dropping the oldest N thinking blocks, and N sometimes lands between two consecutive ones in the same turn. Problem?**

Yes, move the boundary. On Claude models with preserved thinking, Claude Haiku 5.5 among them, thinking blocks that sit in one turn with no other block between them are checked together. They work as a single unit: omit all of them or omit none.

Leaving out the oldest thinking is allowed, so your general approach is fine. Count in groups rather than individual blocks, and when the cutoff falls inside a run of consecutive thinking blocks, either keep the entire run or leave the entire run out. Claude loses the reasoning in whatever you leave out, and those blocks should stay out on later requests.